**Can I keep the same MCP Inspector token between restarts? I set `MCP_PROXY_AUTH_TOKEN` back in v1.**

You can, but the variable has a new name. The MCP Inspector's web backend checks a session token on its `/api/*` routes, and by default it generates a random one every time it launches. To pin the token to a fixed value, set `MCP_INSPECTOR_API_TOKEN`:

```bash
MCP_INSPECTOR_API_TOKEN=my-fixed-token mcp-inspector --web
```

`MCP_PROXY_AUTH_TOKEN` is the deprecated v1 name for the same setting. The backend still reads it, but only when `MCP_INSPECTOR_API_TOKEN` is unset, so if both are present the new name is the one used. Move your scripts to `MCP_INSPECTOR_API_TOKEN`.